**Q: What does a webhook handler for Zoom QSS events look like in code?**

The QSS monitoring use case in the partner-built Zoom plugin for Claude gives this JavaScript example for Quality of Service Subscription events:

```javascript
app.post('/webhook', (req, res) => {
  const { event, payload } = req.body;
  
  if (event.startsWith('qss.')) {
    // Process QSS data
    const { meeting_id, participant_id, metrics } = payload;
    
    // Send to your monitoring dashboard
    dashboard.ingest({
      meetingId: meeting_id,
      participantId: participant_id,
      bitrate: metrics.bitrate,
      latency: metrics.latency,
      jitter: metrics.jitter,
      packetLoss: metrics.packet_loss
    });
  }
  
  res.status(200).send();
});
```

The route reads `event` and `payload` from `req.body` and filters with `event.startsWith('qss.')`. For a matching event, it takes `meeting_id`, `participant_id` and `metrics` from the payload, then sends bitrate, latency, jitter and packet loss to the monitoring dashboard. Because `res.status(200).send()` sits outside the `if` block, events whose names don't begin with `qss.` also receive a 200 response.